When a turn misses the prompt cache, the useful question is where its prefix stopped matching the previous turn. The Messages API answers with a `cache_miss_reason`. Getting it takes two additions to the request: the `diagnostics.previous_message_id` parameter and the beta header `cache-diagnosis-2026-04-07`. The feature is named cache diagnostics, and it was released in beta on May 13, 2026.